**I grouped the Claude API cost report by workspace, but one line has `"workspace_id": null`. Whose spending is that?**

That line belongs to your default workspace. In results from the legacy `GET /v1/organizations/cost_report` endpoint, `workspace_id` holds the ID of the Workspace a cost is associated with, for example `"wrkspc_01AbCdEfGhJkLmNpQrStUvWx"`. It is `null` in two distinct cases: when the request doesn't group by workspace, and when the cost comes from the default workspace.

Your request decides which meaning applies. With `workspace_id` in `group_by[]`, as in your call, a null value identifies the default workspace. Without that grouping, every item has a null `workspace_id`, and the field says nothing about where the cost arose.